An application sometimes needs a tool call from Claude even for a question that Claude could answer without one. If one particular tool is needed, set the Claude API's `tool_choice` type to `tool` and give that tool's name. If any of the supplied tools will do, set the type to `any` and leave the selection to Claude. Both settings go by the name forced tool use. They work on models that accept forcing, such as Claude Opus 5, and fail with a 400 error on some others, including Claude Sonnet 5.6.